Name first, full `https://` address second, and nothing more: that is the input for adding a remote MCP server to claude.ai as a connector from Claude Code. The Notion server shows the order:

```bash
claude mcp add --web notion https://mcp.notion.com/mcp
```

If you pass additional options, you have two ways forward. You can take out the ones listed in the error, or you can switch from `--web` to `--transport http` and keep the server in your Claude Code configuration. The error that signals this is `--web takes only a name and an https address`.